**`pbcopy` as an example of a platform-specific command**

`pbcopy` is the tool that the command-development skill's marketplace-considerations reference (plugin-dev plugin) uses to illustrate what distributed Claude Code slash commands should avoid. The reference marks !`pbcopy < file.txt` as bad because it is macOS-specific. Its good version checks for each clipboard tool with `command -v` before using it:

```bash
if command -v pbcopy > /dev/null; then
  pbcopy < file.txt
elif command -v xclip > /dev/null; then
  xclip -selection clipboard < file.txt
elif command -v clip.exe > /dev/null; then
  cat file.txt | clip.exe
else
  echo "Clipboard not available on this platform"
fi
```

The order is `pbcopy`, then `xclip`, then `clip.exe`, then a message.